The dated `type` of a client toolset entry in the Claude Messages API (`computer_toolset_20260801` or `browser_toolset_20260801`) fixes the names of the toolset's member tools, so the entry takes no `name`. For the same reason, new members appear only when a new dated `type` is released. Three fields are optional: `configs`, `cache_control` and `allowed_callers`, the last of which accepts only `["direct"]`.

```json
{
  "type": "computer_toolset_20260801",
  "allowed_callers": ["direct"]
}
```